Aiko is cataloguing every Claude API call that her fitness-coaching product makes, noting for each one its release status and the type it returns. She reaches the call that removes a member's user profile after the member leaves, and both columns are still blank.

That call is Delete User Profile, `DELETE /v1/user_profiles/{user_profile_id}`. Anthropic documents it in the beta part of the Claude API reference, so "beta" belongs in her first column. Its return value is a `BetaDeletedUserProfile` object, which fills the second. The documented 200 response looks like this:

```json
{
  "id": "uprof_011CZkZCu8hGbp5mYRQgUmz9",
  "type": "user_profile_deleted",
  "user_profile_id": "uprof_011CZkZCu8hGbp5mYRQgUmz9"
}
```

A usage note worth adding to her catalogue: the product should stop sending a profile's ID before it deletes that profile.